Connectors in Claude Cowork let Cowork work directly with a user's systems, such as Microsoft 365, Google Drive and NetSuite. They are set up by navigating to Customize → Connectors in Cowork. The user controls the permissions and access. Cowork is more powerful with this direct link to the systems that hold the user's files and data.